**When `reach` is computed**

`reach` is the Claude Enterprise Plugins API field that summarizes how far a plugin version reaches on members' machines and beyond, using the values `remote`, `privileged`, and `contained`. The server normally works the value out at the moment the version is stored, applying the rules in force then. Because of that timing, the value on an older version can understate how far the version really reaches.